# How to Trace a Figure in an /alts-brief Brief

Briefs from the /alts-brief skill, part of Anthropic's Claude for Financial Advisors plugin, are meant to let an advisor or reviewer check a number against the platform that supplied it. A "read" below means one data pull from a connected platform.

1. **Start at the Sources line above the position table.** Every platform read is named there with `OK`, `NOT CONNECTED`, `NOTHING FOUND` or `PARTIAL`. A liquid platform the advisor didn't name as book of record shows "not read — [system] is the book of record". When the alts book spans several of iCapital, Addepar and CAIS, each figure says which one it came from.

2. **Find the citation.** If the read returned one after a value, it is beside that figure or in a numbered note under the table that the figure points to. It names the platform and keeps its citation id and page. Only the document's name may have been shortened, and the skill forbids moving a citation to another figure or dropping it.

3. **Find the link.** Any link a read returned under `sources:` appears whole in that platform's Sources entry, after the status, whichever status it was. The brief has no separate list of links. A platform's disclaimer also appears only as a link in that entry.

4. **Ask to see what was cited.** On this request the skill has Claude list the plugin's providers directory:

```
${CLAUDE_PLUGIN_ROOT}/providers/
```

If a folder there is named for the platform, Claude reads every file in it and follows what they say about showing a cited source. Without that folder, or without such instructions in it, Claude says it can't open the material from there and gives the citation and link as the brief carries them.